**How `ncr-writeup` reports a Quality Register update**

The `ncr-writeup` skill of Claude for Manufacturing ends a successful update of the Quality Register, the site's list of nonconformance reports, with two lines. The first gives the register's name and URL, as in "Updated **Fairview: Quality Register**, `<url>`. Private to you until you share it." The second is the sensitivity line: "Internal: it lists customer names and notification deadlines. Check who you share it with." The skill tells Claude never to describe the register as "shared" or "posted."